**Skill + Subagent and CLAUDE.md + Skills in Claude Code**

In the Skill + Subagent pattern, a Claude Code skill spawns subagents, which are isolated workers with their own context, to do parallel work. An `/audit` skill might kick off security, performance, and style subagents. In the CLAUDE.md + Skills pattern, CLAUDE.md holds always-on rules and skills hold reference material loaded on demand. For example, CLAUDE.md says "follow our API conventions" and a skill contains the full API style guide.